**An extra `cache_control` marker for requests with 20 or more new blocks**

A second `cache_control` marker keeps Messages API prompt caching working when one request adds 20 or more content blocks, since the API looks for cached text only among the last 20. Put it on Claude's previous reply so the API also checks from there. If that reply has 20 or more blocks by itself, as a reply with many citations can, put it on the user's previous message instead. With the one-hour cache, include the `ttl` there too, because a one-hour marker has to come before any five-minute one:

```python
{"type": "ephemeral", "ttl": "1h"}
```